After her organization shut down its three GitHub pull request agents, an administrator named Odile told the teams that the whole feature was gone. The next day a mobile developer mentioned that he had just typed a slash command in Claude Code and received a review with fixes on his own pull request.

Nothing failed during the shutdown. Turning off the Claude Ship agents (Claude Approvals, PR Steward, and Code Review, in that order) leaves two commands on: `/ship` and `/steward`. The developer used `/ship`, which gives a review and fixes locally on one of the user's own pull requests. Both commands have to be turned off separately from the agents. If Odile wants a complete shutdown in her Team or Enterprise organization, she should add `/ship` and `/steward` as a final item after the three agents.